**Picking up a thread turn from where it last paused**

To carry on a turn that paused on a thread, point at the most recent paused response, supply the token, and send no messages. Drop `system` and `tools` from the body, and set both `resumption-2026-10-08` and `message-threads-2026-08-12` as beta headers, which all requests of the thread need. With `claude-opus-5-6` the body looks like this:

```json
{
  "model": "claude-opus-5-6",
  "max_tokens": 32768,
  "messages": [],
  "thread": { "type": "continue", "previous_message_id": "msg_..." },
  "resumption": { "type": "enabled", "token": "..." }
}
```

On the Claude API this is the continue request for message threads with Resumable Messages, a beta feature.